To supply test data in the form of an incident conversation, On-Call Kit (the GitHub repository anthropics/oncall-kit) includes invented incident threads. One such thread follows a chat sequence from alert to investigation, root cause, fix and resolution, and includes these messages:

```
**Priya Shah**: root cause: queue stalled: lock contention in coordinator after burst.
**Priya Shah**: fix: restarted coordinator; drained.
**Priya Shah** [+44m]: metrics back to baseline. resolving. ✅
```

Those lines come from `INC-2012.md`, marked "FICTIONAL — test fixture", which sits among the fictional threads in `test-fixtures/corpus/threads/`.